The address `https://echo.<your-tunnel-domain>/mcp` is entered in pieces when a Claude Console session is set up to call a tunneled MCP server. MCP tunnels on Claude Platform are in research preview. The setup starts with **Create session** on `platform.claude.com/sessions` and **Create new agent** from the **Agent** dropdown. Clicking **MCP server** under **MCP servers** lets the developer choose the tunnel. An environment is selected before the final **Create session** click, and a warning can report that it blocks MCP servers. For the quickstart's sample server, `echo` goes in **Subdomain** and `mcp` goes in **Path**.